**Classifying context categories and detecting an older CLI**

Used, free, buffer and deferred are the four labels a context category can have in the TypeScript Claude Agent SDK's `get_context_usage` control response. They line up with the `/context` result's `context_usage` rows and are read from `kind`, a field that version 0.3.268 added. That release also let clients distinguish "no permission requests are waiting" from "this is an older CLI": a successful `initialize` response began to contain `pending_permission_requests` every time, even when it is empty.